**How can I check on a Claude plugin I submitted for publishing, or pull it back?**

*I sent my plugin to our organization's library for review and I'm having second thoughts. Is there a status somewhere?*

Look at the plugin's own page, which you open from your plugins list at claude.ai/customize/plugins/yours. It shows whether the submission is waiting for review, denied, or published. If the status is still waiting, you can withdraw the submission from that same page. Waiting for an Owner's review happens when your Team or Enterprise organization's **Publishing** setting is **Requires review**.